**Wouldn't it help the replacement model if I ran the leftover tool call anyway?** *Claude API, Resumable Messages beta. The first model requested a database query and then refused. Another model took the turn, and the query never got a result.*

No, leave it unexecuted. When a refused turn moves to another model under Resumable Messages (beta header `resumption-2026-10-08`), a `fallback` block in the `assistant` message marks the handover. The Claude API skips every tool call that has no result and sits ahead of that block in the same message. Your database query fits that description, so your application must never run it. A related rule already applies at the `refusal` stop: tool calls from a refused response aren't to be run.